The `computer-use-2025-11-24` beta header enables `computer_20251124`, an earlier version of Claude's computer use tool for desktop control. It is used with Claude Fable 5.1, Claude Mythos 5.1, Claude Fable 5, Claude Mythos 5, Claude Opus 5, Claude Sonnet 5, Claude Opus 4.8, Claude Opus 4.7, Claude Opus 4.6, Claude Sonnet 4.6, and Claude Opus 4.5, the last of which is deprecated on Anthropic-operated platforms. A `tools` entry sent with this header looks like this:

```json
{
  "type": "computer_20251124",
  "name": "computer",
  "display_width_px": 1024,
  "display_height_px": 768,
  "display_number": 1
}
```